# Worked Example: Scoping a Zoom Meeting-Creation Function

A developer is writing a function that creates a Zoom meeting for a user, in an app that uses Zoom User OAuth. The steps below follow the OAuth scopes-architecture guide in the partner-built Zoom plugin from Anthropic's knowledge-work-plugins GitHub repository. A scope is a permission string that limits a token's API access.

The developer begins by recording the required scope in a comment, as the guide recommends and demonstrates:

```javascript
/**
 * Create a meeting for a user
 * Required scope: meeting:write:admin (Classic) or meeting:write:meeting:admin (Granular)
 */
async function createMeeting(userId, meetingData) {
  // ...
}
```

Two scopes satisfy the function, so the next step is choosing one. The classic scope `meeting:write:admin` is broad: per the guide it includes create, update, delete, settings and more. The granular scope `meeting:write:meeting:admin` allows only creating and updating meetings. Because the guide advises granular scopes for specific operations, and this function only creates meetings, the developer picks the granular one.

After a user authorizes the app, the developer confirms what was granted. In User OAuth the token exchange returns the granted scopes in a `scope` field, and `scope.split(' ')` converts that string into an array of the form `['meeting:read', 'user:read', ...]`:

```javascript
const { access_token, scope } = tokenResponse.data;
console.log('Granted scopes:', scope.split(' '));
```

The developer looks for the chosen scope in that array. The guide also lists an API call for getting a token's scopes, with the token placed in the `Authorization` header:

```bash
curl -H "Authorization: Bearer {access_token}" \
  https://zoom.us/oauth/token
```